**The error `'BinaryAPIResponse' object has no attribute 'content'`**

Saving a file downloaded through Anthropic's Files API can fail with the message `'BinaryAPIResponse' object has no attribute 'content'`. It appears when code assigns `file_content = client.files.download(file_id)` and then writes `f.write(file_content.content)`, because the returned object lacks that attribute. The Skills cookbook in anthropics/claude-cookbooks covers the error in its CLAUDE.md, where the corrected line is `f.write(file_content.read())`, obtaining the bytes from the `.read()` method.